**Do I create the issuer, service account and rule one at a time on three different screens to connect Kubernetes to the Claude API?**

One wizard covers all three. In the Claude Console, open the Workload identity page at `platform.claude.com/keys/workload-identity`, click **Connect workload** and pick the **Kubernetes** tile. The wizard registers the federation issuer (the signer of your cluster's tokens), creates an Anthropic service account, and creates the federation rule that maps your Kubernetes identity to it.

Have the issuer URL, the JWKS choice (`inline` or `discovery`), the subject and the audience ready. The Console is optional for Workload Identity Federation: the same issuer and rule values can be sent to the Admin API. Afterwards, put the rule's `fdrl_...` ID in the pod's `ANTHROPIC_FEDERATION_RULE_ID`.